**What should the `uses:` line look like when I add the validate-plugins check to my repo's workflow?**

It takes the action's path in anthropics/claude-plugins-community, followed by `@` and a full commit SHA. The RELEASING.md file for validate-plugins, the GitHub Action that validates Claude plugin marketplace repositories, shows the right and wrong forms together:

```yaml
# Correct
- uses: anthropics/claude-plugins-community/.github/actions/validate-plugins@2b3c4d5e6f7a8b9c0d1e2f3a4b5c6d7e8f9a0b1c

# Wrong — do not ship this
- uses: anthropics/claude-plugins-community/.github/actions/validate-plugins@main
- uses: anthropics/claude-plugins-community/.github/actions/validate-plugins@v1
```

The hash in the correct line illustrates the format; pin to the commit SHA of the release you want. References ending in `@main` or `@v1` are marked as wrong and not to be shipped, because both are mutable refs that would let anyone with push access to the repository run arbitrary code in your CI.